SSO (single sign-on) and RBAC (role-based access controls) do separate jobs on Claude Enterprise. SSO determines who can log in. RBAC determines which Claude product surfaces a person can access after logging in, and those surfaces include Claude Cowork, the product for delegating multi-step knowledge work to Claude. An admin preparing a Cowork rollout sets up SSO first and then configures RBAC as the next step.